**Q: Curious whether any big enterprise is using WAG internally. Is there a real example, and what did it change for them?**

CVS Health is one. It uses Workload Authorization Grant (WAG), the OAuth-based open standard that gives each agent its own short-lived credential, to connect agents built on Claude Managed Agents to its internal MCP servers. CVS Health also added this setup to its supported reference architecture. The practical result is that teams across the organization can build agents without needing an administrator to set up each one by hand. Anthropic described this use in its December 8, 2026 announcement of WAG support.